# Design Note: The Preprocessing Half of a RAG Pipeline for Claude

**Scope.** In retrieval-augmented generation (RAG), some work depends on a user's question and some does not. This note covers the part that does not: chunking the source text, generating embeddings and storing them. All three happen ahead of time. Everything else in the pipeline, from embedding the question to sending the prompt to Claude, waits until a user submits a query.

**Stage 1: chunking.** The pipeline begins by breaking the source document into manageable chunks. A company report, for instance, might yield one chunk for medical research and another for software engineering.

**Stage 2: embedding.** An embedding model converts each text chunk into a numerical embedding, a vector of numbers.

**Normalization.** Before storage, every vector is scaled so that its magnitude equals 1.0. The embedding API typically handles this automatically, but developers should know that it takes place. With two-number vectors the effect is easy to see: [0.97, 0.34] turns into [0.944, 0.331], and [0.30, 0.97] turns into [0.295, 0.955]. Plotted, both results land exactly on the edge of a unit circle.

**Stage 3: storage.** The normalized embeddings go into a vector database. This kind of database is specialized for long lists of numbers and is optimized for three operations on them: storing, comparing and searching.

**Hand-off.** Once the embeddings are stored, preprocessing is complete and the system pauses. The next event is an incoming question, which starts the query-time steps that find the closest stored embedding and build a prompt for Claude.